Revocations in the cleanup after a Claude Enterprise MCP tunnel domain or ID fix need someone with the Owner or Primary Owner role, so plan for that person's help. The work can span two pages. Setup tokens that you got for the correct tunnel are revoked on that tunnel's own page. Tokens and the certificate authority (CA) used on a wrong tunnel are revoked on the wrong tunnel's page, except for those that its installs still use. Both pages open in claude.ai from **Organization settings > Tunnels**.